The figures 500+ legal sources and 60+ jurisdictions describe the reach claimed for one legal research tool sold on the Claude Marketplace. A search across those sources is said to return a clear answer along with citations a legal team can check. The tool belongs to Harvey, a legal AI platform powered by Claude, and the numbers come from Harvey's own listing.